**Q: Our telemetry endpoint had an outage, and nothing has arrived from Claude since we fixed it. Shouldn't delivery just resume by itself?**

Not if the destination was disabled. A telemetry destination can be disabled automatically after deliveries to it fail, and then no telemetry is sent to it until an administrator enables it again. The Claude Compliance API's activity feed records this as `platform_telemetry_destination_auto_disabled`:

```http
GET /v1/compliance/activities?activity_types[]=platform_telemetry_destination_auto_disabled
```

If that event is there, ask an administrator to re-enable the destination. It's also worth ruling out a deletion, which appears as `platform_telemetry_destination_deleted`. The original registration of the destination for your organization appears as `platform_telemetry_destination_created`.